A Claude Tag routine created in a Slack group DM (a direct message among several people) posts its output in that group DM and nowhere else. The limit matches a wider rule about other channels: when working from a group DM, Claude can't post, reply, or react outside it. Both rules are among the ways a group DM differs from a Slack channel.